**The presentation pass in math-olympiad**

The presentation pass is a step in math-olympiad, Anthropic's Claude Code plugin for solving competition math problems with adversarial verification. It produces clean LaTeX/PDF output of the solution. Its place in the sequence is fixed by a condition in the plugin's README: the pass runs after verification passes, so the polished document comes only once the proof has been through the checks.